"How Anthropic and Asana transform work at scale with AI agents" is a webinar on claude.com that is available on demand. Its subject is the use of Claude-powered AI agents to transform work at scale. The session explains how AI agents address core enterprise use cases, and it offers what its description calls "actionable guidance on where to start." Tony Chang of Asana and Janak Sevak of Anthropic are the two featured speakers.